**I'm calling the Safety Cases list over raw HTTP with no SDK. How does pagination work?**

*In other APIs I've used, fewer results than the page size meant I was done.*

That rule fails here. In the Safety Cases API, a beta part of Claude Platform's Compliance API, a page can be short or even empty while more results remain. The only end signal is `next_page`.

A list response has two fields, `data` and `next_page`. Process `data`, then look at `next_page`. If it has a value, repeat the request with that value sent as `page`. Stop when the response looks like this, whatever `data` contains:

```json
{ "data": [], "next_page": null }
```

Keep the filters and order the same on each of these requests.